Claude Code gives Claude broad access to a developer's project: Claude navigates the codebase, edits multiple files and runs commands to verify its work. According to Anthropic's article of October 8, 2025, "Beyond permission prompts: making Claude Code more secure and autonomous", this much access to a codebase and files can introduce risks, especially in the case of prompt injection. The example Anthropic gave was Claude deleting files that the user didn't intend to delete.